Noor administers Claude Desktop for a publishing company that uses a third-party provider. An editor who works through long manuscripts in the Claude tab says conversations seem to be compacted sooner than they used to be.

The Claude Code 2.1.352 changelog records the reason. Auto-compact, which compacts a conversation automatically according to a window size, changed in Claude Desktop's Claude tab on third-party providers. For Sonnet 5.5 and Haiku 5.5, the window became 500K, where it had been 1M. With half the window, the editor's sessions on those two models reach compaction earlier.

Noor can adjust this, because admins can set `autoCompactWindow` to change the window. The entry is specific to the Claude tab, third-party providers, and Sonnet 5.5 and Haiku 5.5.